A data engineer reopens yesterday's conversation about a pipeline migration in VS Code. Where the prompt box should be, the Claude Code VS Code extension shows `This session is still open somewhere else`, along with an **Open here anyway** option. She is in a hurry and tempted to click it at once.

The message means that another Claude Code process currently has this conversation open. The extension is warning her because using one conversation in two places can mix up its messages.

**Open here anyway** is the right control, but only after she has made sure the other process has ended. That process might be `claude` running in a terminal or the same conversation in another VS Code window. Once it has ended, she clicks **Open here anyway** and continues.